One thousand is the most workspaces that can be named on a single telemetry destination's list in the Claude API. An organization that builds up an `include` or `exclude` list, adding workspaces to choose whose spans the destination receives, works within that maximum of 1,000. The cap belongs to the destination's workspace list, which is filled through the beta Add a Telemetry Destination Workspace endpoint.